An organization that wants fast updates and also wants to keep unauthorized changes out can have both by letting the signature decide. An update that is signed and comes from a trusted supplier should go through automatically, and a change with no signature should be refused outright. This is how Anthropic's guide "Zero Trust for AI agents" reconciles the practices "auto-update on" and "verify signatures before deployment," which it describes as complementary rather than in conflict.